# Choosing how to warn Claude Desktop users before a gateway budget runs out

An administrator whose LLM gateway enforces a budget has several ways to alert Claude Desktop users before they are blocked. The choice depends on whose wording appears and where.

**You want the app's built-in usage display.** Users then see the share used, the reset time and the spend under **Settings > Usage**, and a notice above the message box when they come close to a limit. A Claude apps gateway with a spend limit needs nothing more. Another gateway must serve `GET /api/oauth/usage` beneath its base URL, so a base of `https://llm-gateway.example.corp/claude` gives `https://llm-gateway.example.corp/claude/api/oauth/usage`. This choice is unavailable with a static API key or the `x-api-key` auth scheme, because the app then makes no request for limits. Single sign-on with your identity provider or a credential helper requires Claude Desktop 19.56994.0 or later.

**You want your own sentence across the top of the window.** Set the `banner` configuration key, which displays a one-line notice there. When configuration is served per user, from a bootstrap server for example, the notice can carry that person's figure, such as "You have used 82% of your monthly budget."

**You want your own sentence above the message box.** Set up a status line. You install a program on the user's device, Claude Desktop runs it, and the line that the program prints is shown.

**You want the app to limit consumption as well as warn.** Use Claude Desktop's token limit keys. They limit each user's tokens independently of the gateway's budget, and the app can warn users before they reach that token limit. Check where the token limit applies when you set those keys up.